**Everything (MCP reference server)**

Everything is one of the current official reference servers for the Model Context Protocol (MCP), the protocol whose servers let Large Language Models securely access tools and data sources. It acts as a reference and test server, and it includes prompts, resources and tools. Its code is in the `src/everything` folder of the `modelcontextprotocol/servers` repository on GitHub.